**Q: C# question. What do I filter on to build the "might still need me" list when my client reconnects to an agent session?**

For a Claude Managed Agents (beta) session with async tools, gather two groups from the events of every thread. The first is custom tool calls, which your own code answers. The second is calls whose `EvaluatedPermission` is `ask`. That is the spelling in C# and Go. The field is `evaluatedPermission` in Java and PHP, and `evaluated_permission` otherwise. Deduplicate as you collect: the primary thread also lists the calls that its subagents made, so one call can appear on more than one thread. Keep a single entry per call. This list holds candidates only, so remove the settled calls before you answer anything.